**Building a dashboard on the Compliance API with activity events in one tab and claude.ai chats in another. Will both tabs cover the same time span?**

Not necessarily, because the Compliance API retains those data types differently. The Activity Feed keeps data for 6 years. Chat, file and project content from claude.ai follows your organization's retention policy, and a user can delete that content sooner. The policy is set in claude.ai on the Data and privacy page under Organization settings.

These rules come from the Compliance API's own retention model, which sits outside Anthropic's legacy zero data retention (Legacy ZDR) and HIPAA arrangements. Label each tab's time span separately.